**I'm new to these plugins. When I ask the LSEG one to review my bond portfolio, what happens from start to finish?**

The `/review-fi-portfolio` command in the LSEG Financial Analytics Plugin, found in Anthropic's anthropics/financial-services repository, gives Claude a seven-step workflow:

1. Gather the portfolio holdings from you.
2. Price all of the bonds.
3. Enrich them with reference data.
4. Project their cashflows.
5. Run scenario analysis.
6. Add curve context.
7. Synthesize the report.

Steps two through six each call a tool, in this order: `bond_price`, `yieldbook_bond_reference`, `yieldbook_cashflow`, `yieldbook_scenario` and `interest_rate_curve`. The first step collects your inputs, and the last one combines the results into a single risk and return report.